A security review, a license check and a freshness check accompany each install and update of community-built legal skills (reusable instructions for Claude) when they are fetched from public registries by Anthropic's Legal Builder Hub plugin. Clinic operations, namely the supervisor review queue, case memos, deadline tracking and client intake, are managed by the Legal Clinic plugin. For bar preparation that draws jurisdiction-specific distinctions, grading in the IRAC format of issue, rule, application and conclusion, case briefs and Socratic drilling, Anthropic released the Law Student plugin.